**What existing MCP deployments must change for the refresh token guidance**

No change is required of an MCP Server, and nothing breaks for a Model Context Protocol (MCP) client that was already sending `offline_access` to request refresh tokens. An Authorization Server that already inspects client capabilities keeps functioning too. The guidance only adds to what existed and leaves previously required behavior as it was. These points are the basis on which SEP-2207 (OIDC-Flavored Refresh Token Guidance, created 2026-02-04) declares full backward compatibility.